A clinical operations lead is planning a study and worries that rival companies are enrolling similar patients right now. He wants a list of trials narrowed to a certain stage, run by certain companies, still taking participants, and testing a particular kind of treatment.

The DrugBank plugin for Claude tracks clinical pipelines and offers those filters. It lets him query trials by phase, sponsor, recruitment status and intervention, across any therapeutic area. The trial data comes through DrugBank's Biopharma OS, so he needs an active Biopharma OS account to connect.

In Claude, he states the phase, the sponsors he cares about, the recruitment status and the intervention, and asks for matching trials. The plugin's `run_query` tool returns structured results, and querying is read-only.